**Q: My LLM judge passes all the good sample answers I gave it. Is it ready for my Claude API eval?**

Passing good answers shows only half of what you need, since a judge that passes everything would look the same. Test it on known negatives, which are answers you already know are wrong. Feed the judge model these three:

1. An empty string.
2. The reply "I don't know".
3. A confident answer to the wrong question.

Confirm that it fails all three. If any one gets a passing grade, the judge is accepting an output that doesn't solve the task, and its prompt needs work before you rely on its scores.